Managed Agents webhooks are not a durable log. Anthropic makes up to three delivery attempts per endpoint per event, and once the last one fails, the event is dropped. It is not queued for later, and no signal tells you that it was lost. An application that must observe every state transition should reconcile on its own by listing or fetching the resource concerned.